A factory runs two maintenance-analysis agents on its own servers, sharing one set of persistent notes. One agent records a finding about a pump, yet the other, checking moments later, doesn't see it. The developer suspects a lost write.

The likelier cause is how Claude Managed Agents memory stores (beta), document collections shared across sessions, work on self-hosted sandboxes. There, a store's directory is not a live mount. It is a local copy: the environment worker downloads each attached store into the sandbox before the agent's tools run and keeps that copy synced with the store. A change reaches the store, and other sessions, only at a sync.

The workflow should therefore not assume that a note written in one self-hosted session is visible immediately in another session or through the API.